**Do I need to handle `wait` when nothing is running?**

My tool loop for the Claude Messages API only looks for wait calls while it has an async job in flight. Surely Claude can't call it otherwise?

It can. As soon as the wait tool (`wait_20261101`) is in `tools`, Claude may call `wait` in any response, whether or not a call is running. On models that support async tools (Claude Opus 4.8 and newer), the response has a `stop_reason` of `tool_use` and a block like this:

```json
{ "type": "tool_use", "id": "toolu_02", "name": "wait", "input": { "timeout_seconds": 120 } }
```

Answering wait calls is your application's responsibility, so handle them regardless of what's in flight. Write the loop yourself: the SDK's tool runner doesn't support async tools and replies with an error such as `Error: Tool 'wait' not found`.